**We have Claude watching a channel and running a routine in Slack. I assumed it would announce any disconnect there. Will it?**

No. Claude Tag posts a disconnect message, the note that begins "I got disconnected partway through and may not have finished" or "I lost my connection", only in a thread where you're working with Claude. A direct-message thread counts as one of those. Claude doesn't post the message in a channel it's only watching, and it doesn't post one from a routine.

The message signals that the sandbox machine running a thread's session stopped partway through a turn. Because watched channels and routines never show it, its absence in those places doesn't tell you whether a disconnect happened.